When writing instructions inside a Claude Code plugin skill, state the action and leave out who performs it. A sentence like "Parse the frontmatter using sed." meets that standard, while "You can parse the frontmatter...", "Claude should extract fields..." and "The user might validate values..." do not. This rule on objective, instructional language comes from skill-development, one of the skills in Anthropic's plugin-dev toolkit.